A finance analyst asks Dev which steps of a contract-review agent use the most tokens. Dev has been estimating from message length in a spreadsheet.

Session events from Claude Managed Agents on Amazon Bedrock (beta header `managed-agents-2026-04-01`) record this per request. When the agent initiates a model request, the session emits `span.model_request_start`; when the request completes, it emits `span.model_request_end`. The end event has `model_request_start_id`, the id of its matching start event, `is_error`, a boolean or null that says whether the request resulted in an error, and `model_usage`, the token usage for that request.

Dev calls `GET /anthropic/v1/sessions/{session_id}/events`, filters with `types[]` for those two event types, pairs them through `model_request_start_id`, and reads `model_usage` in place of his estimates.